Every engineer on Wen's team writes up design choices in a different order, and as their technical writer she spends hours hunting for the proposal or the next steps. She asks what layout the `/architecture` skill in Anthropic's Engineering plugin uses for its Architecture Decision Records (ADRs).

Below its header lines, the template has six sections in a fixed order:

1. **Context** describes the situation and the forces at play.
2. **Decision** states the change being proposed.
3. **Options Considered** assesses the alternatives.
4. **Trade-off Analysis** gives the key trade-offs between options with clear reasoning.
5. **Consequences** records the effects of the choice.
6. **Action Items** is a numbered checklist of implementation steps and follow-ups.

In that layout Wen finds the proposal in the second section and the next steps in the last.